**Preserved thinking makes `messages` a grow-only list**

Preserved thinking is the Claude API behavior that connects a thinking block to all the content preceding it in the conversation. For an agent with thinking enabled, the practical rule follows directly: treat `messages` as append-only. New questions, assistant responses and tool results go on the end. Messages already in the list stay exactly as they were sent or received, because later thinking blocks are tied to them.

```python
# Python SDK: the history only grows
messages.append({"role": "assistant", "content": response.content})
messages.append({"role": "user", "content": results})
```